A language-flashcard company's Google Cloud organization allows resources in only a few locations. Its developer, filling in the form that links a bucket to Claude, is tempted to accept the preset location and sort it out later.

The form is the **Connect storage** dialog for customer-owned storage in Enterprise Frontier Safeguards (EFS, in beta). **Google Cloud region** starts at `us-east5`, and another supported region can be selected. Whichever one the bucket uses must be allowed by `constraints/gcp.resourceLocations`, so the developer compares the two now.

Sorting it out later is costly. Clicking **Continue** fixes three values: the project number, the bucket name and the region. Changing any of them afterward means deleting the storage destination, the Console's record of the bucket, and connecting it again. The bucket name should be new and unlikely to be in use already.